An inventory planning app already assembles live text for its main agent. Now it must show two helper agents as well, and the developer asks whether to write a new parser and whether all streams can feed one shared buffer.

No new parser is needed. In Claude Managed Agents (beta), the preview events `event_start` and `event_delta` look the same on a session thread stream as on the session-level stream. The accumulate-and-reconcile pattern carries over as is: note the `id` in `event_start`, append each delta's text at `(event_id, delta.index)`, swap in the buffered `agent.message` when it arrives, and close leftovers on `span.model_request_end`.

The buffer should not be shared, though. Run one accumulator instance per stream connection. An accumulator is the state that collects fragments into a preview, so this app, reading the session stream and two thread streams, runs three.